**The sprint-planning skill in Anthropic's product-management plugin**

Anthropic's GitHub repository anthropics/knowledge-work-plugins contains a product-management plugin, designed primarily for Cowork, Anthropic's agentic desktop application, and also usable in Claude Code. One of the plugin's skills is sprint-planning. Its job is to plan a sprint: it scopes the work, estimates capacity, sets goals and drafts a sprint plan.

The skill's description names four situations that call for it. The first is kicking off a new sprint. The second is sizing a backlog against the team's availability, with paid time off (PTO) and meetings taken into account. The third is deciding which items are P0, meaning they must ship, and which are stretch. The fourth is handling carryover, the work left unfinished in the last sprint.

No connected tools are required for the core work. In standalone mode, which always works, the skill does five things:

1. It defines sprint goals and success criteria.
2. It estimates team capacity, accounting for PTO and meetings.
3. It scopes and prioritizes backlog items.
4. It identifies dependencies and risks.
5. It generates a sprint plan document.

That document follows a Markdown template. The header gives the sprint name, the start and end dates, the team size counted in engineers, and a sprint goal written as one sentence. Six parts follow in order: Capacity, Sprint Backlog, a line comparing planned capacity with sprint load, Risks, Definition of Done and Key Dates.